**Design note: file handling for a sales-report tool built on Claude**

*Context.* The tool analyzes sales datasets and produces charts. One deployment runs on Claude Platform on AWS, and a second runs on Claude Models on Google Cloud (Anthropic managed). Both use the Files API, which stores an upload at `/v1/files` and returns a `file_id` for reuse.

*Two ways of using files.* Quick questions go through the Messages API, with the `file_id` placed in a `document` or `container_upload` block. Longer jobs run in Managed Agents sessions, where uploads are mounted read-only under `/mnt/session/uploads` and anything the agent writes to `/mnt/session/outputs/` can be downloaded with the Files API.

*Platform check.* Claude Platform on AWS offers the Files API for both Messages and Managed Agents, with every model included. The Anthropic-managed Google Cloud offering has the same coverage: both APIs, all models. The design consequently needs no fallback for missing file support in either deployment, and switching models later will not remove access to the Files API.

*Lifecycle.* Stored files persist until an explicit delete or until their configured expiration arrives. Because the end of a job does not remove anything, the tool deletes each dataset once its report has been downloaded.

*Data handling record.* For the architecture inventory, the `/v1/files` endpoint carries two statuses: it is not eligible for zero data retention, and it is not eligible for HIPAA. The tool has no requirement for either, so these entries are recorded for reference and do not alter the design.